**Stepping through an automated tool loop in Go**

To read messages while the Claude Go SDK handles tool execution and the request/response cycle, write `for message, err := range runner.All(ctx)` and test `err` on every pass. The `runner` value is assembled from a slice of tools followed by request settings nested inside `anthropic.BetaToolRunnerParams`. It comes from the beta method `client.Beta.Messages.NewToolRunner`, shown here with `anthropic.ModelClaudeOpus5_6`, an existing client and context, and a previously defined tool named `calculateSum`.

```go
runner := client.Beta.Messages.NewToolRunner(
	[]anthropic.BetaTool{calculateSum},
	anthropic.BetaToolRunnerParams{
		BetaMessageNewParams: anthropic.BetaMessageNewParams{
			Model:     anthropic.ModelClaudeOpus5_6,
			MaxTokens: 1024,
			Messages: []anthropic.BetaMessageParam{
				anthropic.NewBetaUserMessage(anthropic.NewBetaTextBlock("What's 15 + 27?")),
			},
		},
	},
)

for message, err := range runner.All(ctx) {
	if err != nil {
		log.Fatal(err)
	}
	fmt.Println(message)
}
```